**Questions and answers on wording a rubric for a Claude app eval**

In a model-graded eval of a Claude-powered application, a judge model reads a rubric, which is a list of quality criteria, and grades the app's output against it. These questions come up while drafting one.

*The app owner said, "It shouldn't cite Wikipedia." Does that sentence go in as written?*
No. Find the principle that the remark stands for and write that: "cites credible sources." A criterion tied to one domain captures a single instance of the concern and misses the rest.

*Why list criteria that were rejected?*
The owner has to review the proposal. When it shows both the kept and the dropped criteria, with a one-line reason for each, the owner can restore a dropped one. Without that list, the owner cannot tell a deliberate omission from an oversight.

*Can the factual statements in a drafted rubric be trusted?*
Not automatically. A generated rubric can hallucinate just as any generated text can. If a criterion makes a checkable claim, for instance "the API returns field X," compare it with the docs or the code before it becomes part of the grader.

*The wording now reads well. Is the rubric sound?*
Reading cannot establish that. Criteria that seem reasonable on the page may still give credit for the wrong behavior. The one way to find out is to grade a few real cases and study each grade next to the output that earned it.